Team manager Aiko asks why a colleague's Claude account has vanished. The administrator, Ben, suspects the colleague removed it personally and wants to confirm that before answering.

The Compliance API records this case as `account_deleted`, a user-initiated, self-service account deletion. Ben requests only that type from the activity feed:

```
GET /v1/compliance/activities?activity_types[]=account_deleted
```

Each matching record is small. It has `type`, `actor`, `id`, `created_at`, `organization_id` and `organization_uuid`, and no other fields. Ben therefore learns who acted from `actor` and when from `created_at`, but the record has no field giving a reason, so he cannot tell Aiko why it happened. If the `actor` is a `user_actor`, it includes `email_address` and `user_id`, which he can match to the colleague. A page can be shorter than `limit` while `has_more` is `true`, so Ben keeps paging until it is `false`.